**Reference card: packages and namespaces for Managed Agents files in the Anthropic Java SDK**

File handling in Claude Managed Agents (beta) is spread over several Java packages and two client namespaces. A *session* is one run of an existing agent in an environment, and a *resource* is something attached to that session, such as a file.

| Class | Package | Role |
|---|---|---|
| `FileUploadParams` | `com.anthropic.models.beta.files` | Describes a local file to upload |
| `FileListParams` | `com.anthropic.models.beta.files` | Describes a file listing |
| `BetaManagedAgentsFileResourceParams` | `com.anthropic.models.beta.sessions` | Points a session at an uploaded file |
| `ResourceAddParams` | `com.anthropic.models.beta.sessions.resources` | Attaches a resource to an existing session |
| `ResourceDeleteParams` | `com.anthropic.models.beta.sessions.resources` | Detaches a resource |

Handing a local file to a session takes two steps, so it needs imports from two packages. The upload comes first and accepts a `java.nio.file.Path`. The ID that it returns then goes into a file resource, which is placed on the session.

```java
var dataCsv = Path.of("data.csv");
var file = client.beta().files().upload(FileUploadParams.builder()
    .file(dataCsv)
    .build());

var fileResource = BetaManagedAgentsFileResourceParams.builder()
    .fileId(file.id())
    .build();
```

The calls are grouped by namespace as follows:

- `client.beta().files()` uploads and lists files.
- `client.beta().sessions().resources()` works on an existing session: `add` attaches a resource, `list` enumerates them, and `delete` detaches one.
- `client.files()` downloads a session file.

The last line is the exception to remember, because the download is the one call here without `beta()`. Open it in try-with-resources and copy its body to disk. Below, `entry` is an item from the session's file list and `outDir` is a local directory:

```java
try (var download = client.files().download(entry.id())) {
    Files.copy(download.body(), outDir.resolve(entry.id()), StandardCopyOption.REPLACE_EXISTING);
}
```